A podcast producer named Lucas records panel discussions over Zoom and has hired a developer to capture them live. He wants to know whether each guest's voice arrives separately, what form the picture takes, and whether the text shows who said what.

For a bot built on RTMS (Real-Time Media Streams), the answers appear in the RTMS bot guide of the partner-built Zoom plugin, in Anthropic's anthropics/knowledge-work-plugins repository. Step 5 of its flow, processing media data, lists three kinds of data:

- Audio comes as Opus/PCM streams per speaker.
- Video comes as H.264 encoded frames.
- Transcription comes as real-time text with speaker labels.

According to the guide, then, Lucas gets audio per guest and text that identifies the speaker. His developer should plan to handle Opus/PCM audio and H.264 video. The data arrives after the bot connects to the media WebSocket and subscribes to those streams.